According to its Claude marketplace listing, the Saypage plugin serves two commercial goals for Instagram users. The first is turning a Reel's views into customers, which it approaches with a page, a keyword DM (a direct message sent to followers who comment a keyword) and a review of each step. The second is getting paid by brands, using a media kit page built from the user's real numbers.